A spreadsheet attached to a Slack message takes a different path to Claude than a screenshot does. The spreadsheet, like any file that is neither an image nor a PDF, is placed in Claude's working files and opened from that location once the task needs it. Screenshots, other images and PDFs are read directly, provided they fit their size limits. This split describes attachments in Claude Tag, Claude in a Slack workspace.